Write-only arguments in the Anthropic Terraform provider (in beta) take values that Terraform sends to the API but never stores in state or in plans. Two kinds of Managed Agents values use them: vault credential secrets and a deployment's GitHub repository token. They are the exceptions to Terraform's usual handling, in which everything you configure is kept in plain text in state and shown in plan output.